On a Team plan, Claude won't run anything in Slack channels while the organization has no credits loaded. The reason lies in how Claude Tag, the product behind Claude's Slack channel work, is paid for: the cost comes out of the organization's usage balance. The fix is to purchase usage credits, and the page for that is `claude.ai/admin-settings/usage` in Claude's admin settings.